**The Claude API says I modified the latest assistant message, but I didn't**

*I only trimmed older turns, and I still get this 400:*

```text
messages.{i}.content.{j}: `thinking` or `redacted_thinking` blocks in the latest assistant message cannot be modified. These blocks must remain as they were in the original response.
```

Don't take the word `latest` literally. The offending block can sit in any assistant turn of the conversation, so your trimming of older turns is a likely cause. This `invalid_request_error` appears when a thinking block, which holds Claude's reasoning, was edited, moved to a different position, or dropped out of a run of blocks.

Return every assistant turn exactly as you received it. That includes `redacted_thinking` blocks, so check that your code doesn't filter those out.